**Who can sign off on a change that Claude opened?**

When you ask Claude from Slack for a change and a pull request appears on GitHub, you as the requester are allowed to approve it, while Claude is not allowed to approve its own work. This is how approvals operate for pull requests opened through Claude Tag. If the requester's approval alone isn't enough for your team, an additional step lets you make a second approver mandatory on pull requests that Claude opens.